A developer who runs Claude Code daily needs far different capacity than a marketer who uses chat for copywriting. Claude Enterprise handles that gap with limits on individual accounts, called user-level spend caps. The recommended practice is to sort roles into tiers (light, standard, and power, for instance) ahead of rollout and to begin with conservative amounts. An increase granted on request is simpler than a conversation about overspending after the fact.